**Deploying the EFS stack fails with something about `Fn::Select`. What broke?**

That error from the Enterprise Frontier Safeguards (EFS) CloudFormation template tells you the stack name is wrong. It has to be `anthropic-storage-<RoleDigest value>`, where `RoleDigest` is the 20-character parameter that makes the role names unique to the stack. The failed attempt changed nothing. Put the correct digest in both places, `--stack-name` and `RoleDigest=...` under `--parameter-overrides`, and run the command again.

If a stack already deployed with a wrong `RoleDigest` and "Test setup" in the Claude Console has not passed yet, delete the stack and its unused bucket, then deploy afresh. An existing stack under some other name cannot take this template: leave it as is and contact Anthropic.